`relay authenticated` is the log text to look for after you replace a leaked connect token on a Docker Compose install of a Claude Enterprise MCP tunnel. Once the new token is stored, recreate the tunnel client and read its log from the deployment directory:

```bash
docker compose up -d --force-recreate --no-deps tunnel-client
docker compose logs tunnel-client
```

The check passes when the log shows `relay authenticated` and has no `at capacity` line. If it fails, find the cause among the tunnel client errors.